Two people are joining the team behind a public library's catalog assistant. The intern should only look at the agent jobs that the team has set up, while the new engineer has to build and operate them.

On Claude Models on Google Cloud (Anthropic managed), those jobs are deployments, and eight IAM permissions control them. The predefined roles divide them along the line that the team wants:

| Roles | Permissions |
| --- | --- |
| Admin, User, Viewer | `deployments.get`, `deployments.list` |
| Admin, User | `deployments.create`, `deployments.update`, `deployments.archive`, `deployments.run`, `deployments.pause`, `deployments.unpause` |

The intern gets `roles/claude.viewer`, and the engineer gets `roles/claude.user`, both granted on the Google Cloud project. `roles/claude.admin` isn't needed for any deployment route. If the intern tries `POST /v1/deployments`, Google Cloud returns HTTP 403. The Viewer role reaches beyond deployments, because it carries every `get` and `list` permission on workspace resources.